**Worked example: connecting a new user's Slack account to a Claude agent in Java**

Bob has just authorized a Java application to use Slack on his behalf, and the application now has his OAuth access token. The agent runs on Claude Managed Agents and reaches Slack through an MCP (Model Context Protocol) server. The agent definition declares that server with no auth, so Bob's token goes into a vault, the object that holds credentials for MCP servers. All calls use the SDK's `client.beta()` namespace.

First comes the vault, tagged with the application's own ID for Bob. Metadata values are wrapped in `JsonValue` from `com.anthropic.core`.

```java
var vault = client.beta().vaults().create(VaultCreateParams.builder()
    .displayName("Bob")
    .metadata(VaultCreateParams.Metadata.builder()
        .putAdditionalProperty("external_user_id", JsonValue.from("usr_def456"))
        .build())
    .build());
System.out.println(vault.id()); // begins with vlt_, as in "vlt_01ABC..."
```

Next, the credential is created inside it. The vault ID is the first argument, and `BetaManagedAgentsMcpOAuthCreateParams` describes the auth through `mcpServerUrl`, `accessToken`, `expiresAt` and `refresh`. Here `refreshParams` is a `BetaManagedAgentsMcpOAuthRefreshParams` built beforehand.

```java
var credential = client.beta().vaults().credentials().create(vault.id(),
    CredentialCreateParams.builder()
        .displayName("Bob's Slack")
        .auth(BetaManagedAgentsMcpOAuthCreateParams.builder()
            .mcpServerUrl("https://mcp.slack.com/mcp")
            .accessToken("xoxp-...")
            .expiresAt(OffsetDateTime.parse("2026-04-15T00:00:00Z"))
            .refresh(refreshParams)
            .build())
        .build());
```

Finally, a session for Bob attaches the vault. The `agent` and `environment` already exist; an agent is created once during setup and referenced by ID, not created in the request path.

```java
var session = client.beta().sessions().create(SessionCreateParams.builder()
    .agent(agent.id())
    .environmentId(environment.id())
    .asyncTools(BetaManagedAgentsSessionAsyncToolsEnabledParams.builder().build())
    .addVaultId(vault.id())
    .build());
```